An operations engineer named Luis calls a hosted research agent from a nightly cron job. To decide whether a run worked, he searches the output for the word "error" and times the request himself.

The server in the Claude Cookbook notebook "Hosting your agent" (May 22, 2026) already reports this. Each run closes with a Claude Agent SDK `ResultMessage`, a JSON summary holding `subtype`, `duration_ms`, `duration_api_ms`, `is_error`, `num_turns`, `session_id`, `stop_reason`, `total_cost_usd`, `usage`, `result` and `structured_output`.

The notebook's successful run included these values:

```json
{"subtype": "success", "duration_ms": 8163, "duration_api_ms": 8025, "is_error": false, "num_turns": 1, "stop_reason": "end_turn"}
```

Luis can pick out the message whose `type` is `ResultMessage`, check `is_error` and `subtype` for the outcome, and log `duration_ms`, `num_turns` and `total_cost_usd` for his nightly report.